`dv360-account-access` is one of the 12 AI agent skills in Display & Video 360 Skills - Automations.app, a Claude marketplace plugin for Google Display & Video 360 (DV360). The plugin's listing describes it as an audit skill. It audits five things in DV360: account access, user roles, advertiser IDs, report permissions and approval boundaries.